Kwame, a podcast producer on Claude Ultra, is trying to connect his subscription to his developer account so that his show-notes script can use the allowance the plan includes. Partway through, the screen shows an error. He also notices that he's signed in with his work address in one place and his personal address in the other.

Two tips apply when linking a Claude Console organization to claim the monthly API credits of a Max, Ultra, or Team plan. First, sign in to the Claude Console with the same email used on claude.ai, so Kwame should match the two addresses. Second, if errors appear during the linking flow, try again in a few hours.

When he retries, he starts from Settings > Billing on claude.ai and selects "Link organization" in the API credits section.